**What loads from every repository**

Instructions written in `CLAUDE.md` reach a Claude Code self-hosted session from all of its repositories, no matter which directory it begins in. Skills from all of them are available as well, unless the session is a thread in a project. PR Steward sessions differ, reading the repository's instruction files from its default branch rather than from the checkout. In self-hosted environments (public beta, Team and Enterprise plans), the runner that executes the session hands every repository to Claude Code as an additional directory.